**Claude Cookbooks and the Developer Console as learning tools**

The Claude Cookbooks were one interactive way to learn Claude's capabilities, and the Developer Console, with its prompt generator tool, was another. A reference answer in the evaluation of the Claude Cookbook guide on Retrieval Augmented Generation (published July 2, 2024) named this pair. A generated answer that listed the Cookbooks but put "Claude for Sheets usage examples" in place of the Developer Console was graded incorrect against that reference.